**Design note: a Claude RAG project with Voyage AI embeddings on AWS**

*Scope.* This note plans a retrieval augmented generation (RAG) system, in which Claude answers from retrieved documents, modeled on the Python notebook in the Claude Cookbook guide "Retrieval augmented generation" (July 2, 2024).

*Embeddings.* Retrieval in that guide uses embeddings, numeric representations of text, from Voyage AI. For a team working on AWS, the guide's evaluation answers give the AWS Marketplace route as of July 2024. Subscribe to the model package and accept its terms, then obtain the Product ARN for your region. Next, create a JupyterLab space in SageMaker Studio, upload Voyage's notebook there and follow it.

*Order of work.* Tuning the answer prompt waits for three prerequisites that the same evaluation answers list: success criteria that are clearly stated, an empirical way of testing against them, and a draft prompt to improve. An end-to-end evaluation, in which a judge model compares each answer with a reference, supplies the test.

*Time budget.* With Claude 3 Haiku generating, Claude 3.5 Sonnet judging and re-ranking enabled, the recorded run spent about 6 to 7.5 seconds on each question. Its 100 questions therefore needed roughly 10 minutes, with running accuracy printed every 10 questions. Full runs can meet rate limits depending on usage tier, and the complete end-to-end evaluation can be skipped to conserve tokens.

*Known risk.* The judge's verdict is parsed as XML. In the recorded run, "XML parsing error: mismatched tag" appeared on two questions where the explanation quoted literal tags like `<thinking>`, `<answer>` or `<examples>`. Accuracy dropped from 1.0000 at question 10 to 0.9000 at question 20 although questions 11 to 20 all received `<is_correct>true</is_correct>`. Review parsing errors alongside every accuracy figure.